The access of a Claude for Government admin API key is fixed at creation, so decide first which data the script needs. A tool that calls the Analytics API needs **Usage and cost reports**, a tool that calls the Compliance API needs **Compliance activity feed**, and a tool that calls both APIs needs both. These choices appear under **This key can read**, and an existing key's selection can't be edited later.